**We just connected our 33rd GitHub organization. Can one Claude Tag Bundle span all of them?**

No. A Bundle in the beta Claude Tag API (Claude Enterprise only) can hold access in 32 GitHub organizations and personal accounts at most. Two further ceilings apply inside each organization or account: 5,000 individually named repositories with write access, and 5,000 read-only repositories. The API checks these only on repository updates that add an entry, and exceeding any of them returns `400` with `repository_limit_exceeded`.

Don't count from a read alone. These three limits also include access that Get Bundle Repositories leaves out, such as access to a personal account's repositories or to a GitHub organization that was disconnected.